# Postmortem: a support bot that deferred every tool

**System.** A support bot calls `claude-opus-5-6` through the Claude Messages API with prompt caching. A tool declared with `defer_loading: true` is withheld from the model until something surfaces it, and the team set that flag on all of its `tools` entries.

**First symptom.** Requests failed with a 400 error. The API rejects a request whose tools are all deferred, with one exception: the request sends the `inline-tools-2026-09-15` beta header and has a `tool_addition` block somewhere in `messages`.

**Partial fix.** The team added the header and appended a system message that defined a tool by value, meaning a `tool_addition` block whose `tool` is a `tool_definition` holding the entire definition. The error stopped.

**Second symptom.** The turn that introduced this tool missed the cache entirely. Ordinarily a by-value definition is cheap: `tools` and the earlier messages stay as they were sent, the cache hits, and the appended message is the only new input. With no non-deferred entry in `tools`, the first by-value definition costs one full cache miss.

**Final fix.** One tool, `lookup_ticket`, lost its `defer_loading` flag. A single non-deferred tool keeps later definitions from altering the start of the rendered prompt. A tool search tool would have served equally, since it counts as non-deferred.

**Follow-up on breakpoints.** An engineer proposed marking the new definition with `cache_control`. The team recorded three rules of this beta:

- `cache_control` sits either on the `tool_addition` block or inside `definition`, and never in both places.
- It uses up one of the breakpoints that the request is allowed.
- `definition` accepts `defer_loading` too, but a deferred definition can't have `cache_control`.